**Q: Which transport for a remote MCP server, and which for a local one?**

For a remote server, use streamable HTTP with stateless JSON. For a local server, use stdio. These are the recommendations of the mcp-builder skill, Anthropic's guide to building MCP (Model Context Protocol) servers in the anthropics/skills repository.

The skill explains the remote choice by comparison: stateless JSON is simpler to scale and maintain than stateful sessions and streaming responses. Streamable HTTP and stdio are also the two transport mechanisms that the skill lists among the key MCP specification pages to review before building.